**Nobody deleted this chat, I'm sure of it. So why "Chat conversation not found"?**

Deletion is only one explanation. The Compliance API returns that 404 whenever the chat ID in the path does not match a chat readable through the API, and the chat might belong to an organization that your calling key cannot read. The other causes are a hard delete through a previous Compliance API call and removal by your organization's retention policy.

First confirm the ID against a recent `claude_chat_created` or `claude_chat_viewed` activity in the Activity Feed. If the activity is recent and the read still fails, the chat was hard-deleted (through the API or by retention-policy expiry) or sits in an organization outside your key's scope.